# Before and after: an agent's settings on Claude Mythos 5.1 and Claude Mythos 5.2

Consider a Messages API agent that operates a computer, uses the advisor tool (beta) and stores transcripts for later replay. Claude Mythos 5.2 is open only to organizations verified through Anthropic's verification programs, so access is confirmed first. The Python change to the model name is short:

```python
model = "claude-mythos-5-1"  # Before
model = "claude-mythos-5-2"  # After
```

| Setting | Before | After |
|---|---|---|
| Computer use tool | `computer_20251124` | `computer_toolset_20260801` |
| Advisor `model` | `claude-mythos-5-1` | `claude-mythos-5-2` or `claude-fable-5-2` |

The earlier computer use tool draws a 400 error from Claude Mythos 5.2 on every platform except Amazon Bedrock. Adopting the toolset also means updating the agent loop.

**History handling.** The agent builds `messages` itself, so three habits protect Claude Mythos 5.2's reasoning. It returns each `thinking` block exactly as received on every turn, empty blocks included. It appends new turns and leaves earlier ones untouched, which keeps the prompt cache warm as well. It is tested against `claude-mythos-5-2`, with every `prefix_binding_mismatch` entry fixed.

**Transcript replay.** Thinking blocks from Claude Mythos 5.2 are dropped by the API when another account produced them. The replay job therefore sends each stored conversation through the account that created it, or through an account linked to that one.

**Speed.** Claude Mythos 5.2 supports fast mode in Messages API requests, and on the Claude API it is priced like fast mode for Claude Fable 5.2. The `speed: "fast"` setting must be removed in Claude Managed Agents, and on any platform or hosting option where fast mode isn't listed for the model being moved to.